A bike shop's agent asks for stock levels, and the lookup runs in the shop's own code. Tomás, the developer, has been pasting the answer back as if a customer had written it, and he has no clean way to report a failed lookup.

In Managed Agents sessions on Amazon Bedrock (beta), the client provides the result of a custom tool execution with a `user.custom_tool_result` event. Its `custom_tool_use_id` is the id of the matching `agent.custom_tool_use` event. The optional `content` array holds text, image, document or search result blocks, and the optional boolean `is_error` states whether the execution resulted in an error. A failed lookup without content appears in List Events results like this:

```json
{
  "type": "user.custom_tool_result",
  "id": "sevt_01ZyXwVuTsRqPnMkJhGfEdCb",
  "custom_tool_use_id": "sevt_01AbCdEfGhJkMnPqRsTuVwXy",
  "sent_by": null,
  "is_error": true
}
```